Half-finished edits that you haven't committed are a reason to keep Claude on your own machine. A Claude Code cloud session works from a clone of your GitHub repository, and you may not want to commit and push unready code just to get help with it. To keep all your work together and iterate fast without that step, use a local Claude Code session in your IDE, terminal, or Claude Desktop.